**Troubleshooting: credentials and naming in the `anthropic` Ruby gem (Claude Managed Agents)**

**`require "anthropic"` cannot find the library.** The Ruby SDK for Claude Managed Agents is a gem named `anthropic`. Run `gem install anthropic`, then load it again.

**The client has no credentials.** A bare `Anthropic::Client.new` relies on its surroundings. Check that one of three things is present: the `ANTHROPIC_API_KEY` variable, the `ANTHROPIC_AUTH_TOKEN` variable, or a profile from `ant auth login`, the sign-in command of the `ant` CLI. Fix the environment before reaching for a hardcoded key, since the no-argument constructor is the preferred choice for local work.

**An `ant auth login` sign-in is not being refreshed.** Gem versions through at least 2.22.0 do not renew that sign-in at any point. If your program depends on such a profile, the client will not extend it for you. The two environment variables are other credential routes that the same constructor supports.

**The process needs one particular key.** Supply it directly, and reserve this form for that situation:

```ruby
client = Anthropic::Client.new(api_key: "your-api-key")
```

**Your code says `system:` or calls `send(`.** The SDK spells these `system_:` and `send_(`. The underscore exists because Ruby already has `Kernel#system` and `Kernel#send`, and the SDK avoids shadowing them. Update every occurrence in your Managed Agents code.